**Asking about a subagent's progress before it's done**

If you check in on a task that Claude Code is running through a background subagent and Claude answers that the subagent is still running, the results haven't been delivered yet. Claude holds off on presenting them until they come in, which happens on a subsequent turn. The message that carries them is the subagent's completion notification.